1,024 bytes is the upper limit for the hierarchical location of a memory inside its store, written like `/projects/foo/notes.md`. The location begins with `/` in every case, letter case matters, and no two memories in one store share the same value. The Anthropic Terraform provider returns this string as the `path` attribute within the `items` of its `anthropic_beta_memories` data source.